**Questions and answers: what comes with Modify Your Claude Code Desktop by MakeBox**

*What does the plugin include?*
The Claude marketplace listing for Modify Your Claude Code Desktop by MakeBox names two included items, `personalize` and `register.tsx`.

*What is `personalize` for?*
It is the plugin's guide. It takes a person through Modify Your Claude Code Desktop by MakeBox one step at a time, starting from connecting their computer and continuing to picking a ready design and building a theme, a moving background and buttons of their own.

*What does the plugin change?*
It customizes the appearance of Claude Code in the Claude desktop app.

*How many ready themes are there?*
There are 39 themes with moving backgrounds.

*Is a person limited to those themes?*
No. The alternative is to create one's own design. The elements that the listing names for such a design are colors, logo, sound, buttons and links.

*Why is the plugin called a mod?*
The listing applies the word mod to this plugin because it loads its own code inside Claude Code. A person who adds it in order to get one of the 39 themes or to build a custom design is adding a plugin whose code is loaded within Claude Code.